Environment variables seemed the tidiest way for a sourdough-bakery preorder bot's CI job to sign in, so its developer exported `ANTHROPIC_FEDERATION_RULE_ID` and its companions in a GitHub Actions workflow. Authentication breaks during `terraform apply`.

The cause is how the beta `anthropics/anthropic` Terraform provider reaches the Claude API: `terraform apply` connects twice. On GitHub Actions by default, the API accepts an identity token only once, and the federation environment variables fail in that setting. Any other place where an identity token is single-use has the same problem.

A Workload Identity Federation profile avoids it by saving the access token for the second connection. The workflow drops the federation variables and picks the profile by name (`ci` is a sample name):

```bash
ANTHROPIC_PROFILE=ci terraform apply
```

The job should not export `ANTHROPIC_API_KEY` or `ANTHROPIC_AUTH_TOKEN`, since either silently beats the profile unless the provider block sets `profile`.